# Annotated Timeline: One Evening With a Story-Game Narrator

A text adventure uses the Claude API as its narrator, with prompt caching repricing the growing transcript at the cache-read rate. The notes follow one session.

**19:00:00.** Request 1 starts, and the narrator writes a long scene until 19:01:30.

**19:07:00.** The player replies. The gap relevant to the cache's time to live (TTL) is seven minutes, start to start, because generation time counts against the TTL. Measuring from 19:01:30 would understate it.

**19:07 to 19:40.** Gaps range from seconds to many minutes. The cache duration is picked from the distribution of such gaps, since an average hides the long ones. Loops that wait on humans are what the 1-hour duration is for, but it writes at 2x where the default writes at 1.25x, and only prevented misses repay that. For pauses well short of an hour, a `max_tokens: 0` keep-alive request can be cheaper, more so on models whose cache reads cost least.

**19:42.** The player asks for a darker tone. The app appends a `role: "system"` message inside `messages` and leaves top-level `system` untouched, which keeps the prefix. A note meant for one turn only goes in as a `clear_at` reminder. Both forms depend on model availability.

**20:15.** The app wants a different model for the finale. Caches are per-model, so switching now would break the cache. The switch waits.

**20:31.** This request triggers a compaction. It stays on the current model.

**20:33.** The first request after compaction makes the switch, where the cache breaks anyway. A top-level `effort` change would belong here too, or between conversations.

**20:50 to 22:30.** Dinner. Across a gap over an hour, the 1-hour duration costs more than the default.